**I uploaded a broken first version of a custom Agent Skill. Can I remove it and leave the Skill empty until the fix is ready?**

Not on the current Claude Skills API, meaning requests without the `skills-2025-10-02` header. Deleting a Skill's only version returns a 400 error. You have two options: upload the replacement version first and then delete the broken one, or delete the whole Skill. In the Python SDK, the replacement upload looks like this, and it must contain the full file set:

```python
import anthropic
from anthropic.lib import files_from_dir

client = anthropic.Anthropic()

new_version = client.skills.versions.create(
    skill_id="skill_01AbCdEfGhIjKlMnOpQrStUv",
    files=files_from_dir("financial_skill"),
)
```

The `skills-2025-10-02` beta allows deleting the last version, which leaves a Skill with no versions.